Which members of a Java class become parameters that Claude can fill in? For class-based tools in the Anthropic Java SDK (added with `addTool(Class<T>)` on the beta `MessageCreateParams` builder), the SDK generates a JSON schema for the parameters, and two annotations let you adjust its contents. A `public` field or getter method that should stay out of the schema gets `@JsonIgnore`. A field or getter method that is not `public` but should be in the schema gets `@JsonProperty`.

```java
static class FindBook {

    public String title;

    @JsonProperty
    String author; // not public, included

    @JsonIgnore
    public String shelfNote; // public, excluded
}
```